**`400` from the group-by part of a request**

A `400` response to a grouped Usage and Cost Analytics API report (beta, header `analytics-usage-cost-2026-08-24`) can trace back to the grouping itself in two ways. One is a tag key that your organization never created; check it against the tag's name at https://claude.ai/admin-settings/tags. The other is a request that exceeds a limit on grouping by project or project tag. In that second case the error message states the limit, and you change the request to fit it.